**Q: I gave Claude a huge cleanup job in Google Sheets, closed the side panel to get more screen space, and came back to half-finished work. I thought it kept going in the background?**

It doesn't. With Claude for Google Workspace, the beta Claude sidebar in Docs, Sheets, and Slides, closing the sidebar stops the current task. Leave it open until Claude has finished.

A time limit also matters for big jobs: a single long operation can run for up to six minutes before Google stops it, even with the sidebar open. For very large jobs, ask Claude to work in stages. You might ask it to normalize the dates on one tab first, then move on to the next tab.